**Tool results first or assistant message first?**

*While copying turns from a streaming Python tool runner (Claude API, beta), I fetch the tool response at the top of each iteration and sort things out later. Does sequence matter?*

It does. For each yielded stream, get the final message, append it as the assistant turn, inspect `stop_reason`, and only then fetch the tool response for a turn that continues:

```python
for stream in runner:
    message = stream.get_final_message()
    history.append({"role": "assistant", "content": message.content})
    if message.stop_reason not in ("tool_use", "pause_turn"):
        break
    results = runner.generate_tool_call_response()
    if results is not None:
        history.append(results)
```

Your version is risky because `generate_tool_call_response()` executes the tools, so calling it first can run them on a turn where the loop should have stopped.